**My agents worry that bringing in Claude means it replaces them, and that it'll say things in whatever style it likes. What do I tell them?**

Anthropic's customer support agent guide speaks to both concerns. It treats Claude as a way to automate portions of the support process, and one indicator it names is a high volume of repetitive queries. Claude handles large numbers of similar questions efficiently, which frees human agents to work on more complex issues.

On style, you can instruct Claude to represent your brand's tone and values consistently. The guide lists consistent brand voice as its own indicator for using an LLM such as Claude, noting that human agents might vary in how they communicate.